# Code review: replaying earlier blocks to the Claude Messages API

A Python helper prepares blocks from earlier responses, stored as dictionaries, before they go back to `POST /v1/messages`.

```python
def prepare(blocks):
    for b in blocks:
        if b["type"] == "thinking":
            b["thinking"] = b["thinking"][:500]
        elif b["type"] == "redacted_thinking":
            b["data"] = ""
    return sorted(blocks, key=lambda b: len(str(b)))

def from_server_tool(block):
    return block.get("caller", {}).get("type") == "code_execution_20250825"
```

**Truncating `thinking`.** This edit breaks the request. A thinking block has to return unmodified, with its `thinking` text and the `signature` that the API issued. The signature verifies that Claude generated the block, and a modified block results in a 400 `invalid_request_error`.

**Blanking `data`.** The `data` string of a `redacted_thinking` block is opaque and encrypted, so it looks meaningless, yet it must be passed back exactly as a previous response returned it.

**Sorting.** Thinking blocks must stay in their original order, and sorting by length can rearrange them.

**Checking `caller`.** The optional `caller` field on a `tool_use` block has three variants. The type `"direct"` is an invocation straight from the model. The type `"code_execution_20250825"` is an invocation generated by a server-side tool, with a `tool_id` matching `^srvtoolu_[a-zA-Z0-9_]+$`. The variant `ServerToolCaller20260120` uses `"code_execution_20260120"` with its own `tool_id`, and the helper overlooks it.

Revised version:

```python
def prepare(blocks):
    return list(blocks)  # unmodified, original order

def from_server_tool(block):
    caller = block.get("caller") or {}
    return caller.get("type") in (
        "code_execution_20250825",
        "code_execution_20260120",
    )
```